**A partner asked how she's supposed to check the points in a Claude-written summary. What do I change?**

Change the prompt. Claude can be prompted to include accurate citations for all the legal points a summary references. With those citations in place, it is easier for the partner and other legal professionals to review the summarized information and verify it.

Citations do more than save her time. Proper attribution and citation are crucial in legal summaries, both for credibility and for compliance with legal standards. A need for precise citations is also one of the indicators that an LLM such as Claude fits a legal summarization task, so state the citation request explicitly in your summarization prompt.